**How a 12-minute MCP tool survives a five-minute limit**

A 12-minute job can finish in Claude Code even when the limit for its MCP server, connected over HTTP, is five minutes. The tool reports its progress roughly once a minute, and each of these progress updates starts the five-minute wait over. What Claude Code measures is the gap between updates, while the overall duration is left unrestricted by this limit, which is called the idle timeout. The same approach doesn't carry over to the Claude app, where a remote MCP server's tool call is limited to four minutes in total on web and desktop.